A developer building a restaurant supply-ordering agent set the whole toolset to ask before acting, and added a per-tool entry for one tool without giving it a policy. He wonders whether that tool is covered, and which setting wins when the two levels disagree.

Claude Managed Agents on Amazon Bedrock (beta) has two rules for this. A toolset's policy lives in `default_config.permission_policy`, and per-tool settings are entries in `configs`. First, an entry's permission policy overrides its toolset's. Second, an entry sent with no policy is saved with the toolset's policy from that request.

His request set the toolset to `{"type": "always_ask"}`, so the bare entry was saved with `always_ask`, and that tool's calls wait for approval. Had the entry named another policy, such as `always_allow`, that policy would govern the tool regardless of the toolset's setting.